AdWhispr Ads & Marketing Agent, a plugin in the Claude marketplace, names in its listing the situations it is meant for. These include a user wanting to see how their campaigns are doing, find wasted spend, pause or resume a campaign, change a budget or targeting, or launch a new campaign. The listing also covers a user asking who their competitors are and what ads are working.